**Before I rebuild the plugin yet again: are there Plugins API errors that have nothing to do with the plugin's contents?**

Yes. These codes in the Claude Enterprise Plugins API point to the environment instead:

- `sandbox_egress_restricted` (403): the request came from a sandbox in which Claude runs code, and that sandbox has restricted network access. Send the request from outside the sandbox.
- `cmek_key_disabled` and `cmek_key_network_blocked` (both 400): your organization's customer-managed encryption key is unavailable. While it is, archive downloads, creates, version creates, and served-version changes return one of these codes. Restoring the key clears them.

Check `error.details.error_code` in the response before you change any files.